# How to go from user input to an Apollo person match

This procedure follows the first two steps of the enrich-lead skill in the Apollo plugin for Claude Code and Cowork, which tell Claude how to turn typed input into an enriched person record.

1. **Extract every identifier.** Read the user's input for a first and last name, a company name or domain, a LinkedIn URL, an email address and a job title. The job title serves as a matching hint.

2. **Give the credit warning.** Enrichment consumes 1 Apollo credit, and the skill requires telling the user so before the call is made.

3. **Call the match tool.** Use `mcp__claude_ai_Apollo_MCP__apollo_people_match` and send all the identifiers that are available:

| What the input contains | Parameter to pass |
|---|---|
| A known name | `first_name`, `last_name` |
| A known company | `domain` or `organization_name` |
| A LinkedIn URL | `linkedin_url` |
| An email address | `email` |

   In addition, set `reveal_personal_emails` to `true`.

4. **Recover from a failed match.** If no match comes back, switch to `mcp__claude_ai_Apollo_MCP__apollo_mixed_people_api_search` with looser filters. Show the top 3 candidates, ask the user which one is right, and then enrich again.

Take the skill's own sample `/apollo:enrich-lead Jane Smith, VP Engineering, Notion`. Parsing yields Jane as the first name, Smith as the last name, Notion as the company name, and VP Engineering as the title hint. The name goes into `first_name` and `last_name`, and the company into `organization_name`. For `/apollo:enrich-lead sarah@stripe.com`, the address goes into `email`.